**Q: With Enterprise Frontier Safeguards writing to our own bucket, Anthropic's staff still handles the safety reviews, right?**

That responsibility moves to you. Customer-owned storage, meaning a bucket that your organization owns, needs Anthropic Human Review to be off. With it off, people at your organization have to review Safety Cases.

This isn't something you can avoid by skipping the bucket. In the setup of Enterprise Frontier Safeguards (EFS, in beta) on Claude Platform on AWS, only the customer-managed key is optional, and stopping use of your bucket takes the workspace off EFS. Name your reviewers during planning, alongside the cloud admin and the Organization Admin who do the setup.